`applyFilters()` is the combined filter method in the build-dashboard skill, part of the data plugin in Anthropic's anthropics/knowledge-work-plugins repository. It reads every filter, which in the template means region, category, start date and end date, and rebuilds `this.filteredData` from `this.rawData`, excluding any row that fails an active filter. It then redraws the KPI cards, charts and table. `getFilterValue` returns `null` for an "All" selection.

```javascript
applyFilters() {
    const region = getFilterValue('filter-region');
    const category = getFilterValue('filter-category');
    const startDate = document.getElementById('filter-date-start').value;
    const endDate = document.getElementById('filter-date-end').value;

    this.filteredData = this.rawData.filter(row => {
        if (region && row.region !== region) return false;
        if (category && row.category !== category) return false;
        if (startDate && row.date < startDate) return false;
        if (endDate && row.date > endDate) return false;
        return true;
    });

    this.renderKPIs();
    this.updateCharts();
    this.renderTable();
}
```